Claude for Manufacturing, the Anthropic plugin launched on November 12, 2026, works from a manufacturer's own records. It reaches those records through four connectors, each tied to one software system: Autodesk Fusion, Infor, Microsoft 365 and Oracle NetSuite. According to Anthropic, this software sits at the core of manufacturing operations and stays central to how teams run the business.